**I assumed that if my school rolls out Claude for Teachers through the district offering, teachers end up with a cut-down version and lose the standards connection. Is that right?**

No, that is mistaken. Under the Claude for Teachers Enterprise offering for US K-12 schools and districts, teachers get the same teaching skills and the same connection to academic standards in all 50 states. The offering also addresses the administrative side: according to Anthropic, administrators get the controls they need to roll it out. The features that Anthropic names for the offering are single sign-on, role-based access control, domain capture, and a K-12 data processing agreement. Qualifying organizations pay nothing for it.